During code review at a wedding planning marketplace, a pull request proposes asking Anthropic only for cases created after the last run. The author reasons that each case would then arrive exactly once.

For the Safety Cases API (beta, part of the Compliance API), that filter loses information. Filtering on `created_at` misses a Safety Case that closes after it was first read, and one that later gets a Safety Notice, a message from Anthropic about the case. It can also miss a new Safety Case altogether. The right filter is on `updated_at`: store the largest value read and send it as `updated_at[gte]`, or `updated_at_gte` in the Python SDK. Cases that opened, closed, or got a Safety Notice since then all come back. Some will be repeats, which the job handles by updating its copy by `id`.